Roast logs at a specialty coffee company are exported as .csv, and brewing guides are written as .md. A developer building a barista training bot has been copying their contents into fresh .txt files, believing that conversion is required.

No conversion is needed, because both formats are plain text already. Such files can be uploaded for use with the Claude API by giving them an explicit `text/plain` content type. The upload, made through the Files API, returns an `id`, and a `document` block refers to it; in Python:

```python
{
    "type": "document",
    "source": {"type": "file", "file_id": file_id},
    "title": "Pour-Over Guide",
    "citations": {"enabled": True},
}
```

With citations enabled, plain text is chunked into sentences and cited by character indices. Formats such as .docx and .xlsx are a different case: convert those to plain text and include the text directly in the message.